Tomás maintains an employee handbook tool and wants staff to reach it from Claude. His prototype renders forty pages of policy text, with sections that open into subsections and a trail of links across the top. People get lost three levels down.

His prototype is an MCP App, an interactive interface that shows up in Claude's conversational flow, and it uses patterns that Anthropic's design guidelines advise against. Long-form or static content is better viewed externally. Deep navigation, meaning drill-ins, breadcrumbs or multiple views, should be avoided. So should complex multi-step workflows that exceed the scope of the display mode, which is the placement of the app as an inline card, carousel, side panel or full screen. Tomás can leave the full handbook outside the conversation and use the app for information an employee can act on immediately.